# Worked example: a user interrupts a wait (Claude Messages API, async tools)

A coding agent on `claude-opus-5-6` has two slow calls in progress. The application answered `toolu_01` (tests, job-17) and `toolu_03` (build, job-18) with `status: "running"`, so their output comes later as late results. Async tools need no beta header of their own.

Claude then called `wait`, the `wait_20261101` tool, as `toolu_04`. The application holds that call by leaving it unanswered, with no request open. A ready result, a user message or the time limit ends a hold, whichever is first.

After 45 seconds the user types a question. The hold stops there, and the next `user` message answers the wait call with an ordinary result, never a running one. The user's words come last:

```json
{
  "role": "user",
  "content": [
    {
      "type": "tool_result",
      "tool_use_id": "toolu_04",
      "content": "No news. The wait ended after 45 seconds. If a message from the user follows that you have not answered and it needs a tool call, make that call now. Otherwise write your reply in a response with no call, even if you can only say that the work is still running. Do not call wait in that response."
    },
    { "type": "text", "text": "Which jobs are still going?" }
  ]
}
```

The first two sentences are Anthropic's recommended wording for a message with no late result that leaves a call running. The rest, added after a space, is recommended when the user has written and a call stays running. The API checks none of the wording.

Had the tests finished at that moment, the answer would begin with `A result arrived.` The late result for `toolu_01` would sit in the same message, ahead of the user's text, and would repeat job-17 to help Claude tell it from the build. With no late result and nothing left running, the wording is `No call is running.`